The schedule suggestion that deserves the most suspicion is the one saying that nothing misses its date. That warning accompanies two requirements: account for each displaced job and its new slot, and name any commitment left unmet. In one example, a move pushes job 4402 to second shift, where it still makes its date, while job 4390 now misses by one day. Both the warning and the example come from the reschedule guidance of the daily-production-report skill in Anthropic's Claude for Manufacturing plugin.